**Edge-case details in generated policy documents**

Edge-case details are the exceptions and conditions placed in a generated policy document, such as clearance items being final sale. In the Claude Cookbook Python recipe "Generate synthetic test data for your prompt template", the planning text from `claude-sonnet-5-5` (its plan for the test data) says that including a few of them makes a synthetic test case more useful. The same plan states that a support bot grounded in those policies should handle three kinds of questions: those the policies cover, those they only partly cover, and those they don't cover.